**Q: We run Claude Code through Amazon Bedrock, and I assumed `user.id` in our OpenTelemetry events told me which developer did what. The values don't match anyone. Why?**

On Bedrock, `user.id` identifies the installation of Claude Code, not a person. The same is true when Claude Code authenticates with a direct API key, against Google Cloud's Agent Platform, or against Microsoft Foundry.

To attach a real identity, set the `OTEL_RESOURCE_ATTRIBUTES` environment variable per user in the managed settings file, the settings file that administrators deploy. If you also tag telemetry with team attributes, put them in that same value. Sessions signed in to a Claude apps gateway through `/login` need none of this, because their events already include user identity.